**"Set benchmarks for the progress that matters to you"**

"Set benchmarks for the progress that matters to you" is a section of Claude Academy's "AI Fluency for Scientists (beta)". It notes that new models come out often and that their public scores say little about one's own work. Learners build a personal benchmark, a repeatable measure of the tasks they care about, which shows in minutes whether a new model is better at their work.